Runner, input examples and grader are the three working parts of an eval for a Claude-powered app, and all three belong in the repo. Beside them goes the `.claude/hillclimb/<flow>/` directory, with one exclusion: the transcripts in `traces/` are left out. The message on the commit identifies the flow and records its baseline score. In the claude-api skill's `/claude-api build-eval` workflow, this set of contents is the option listed first as "Commit the eval (Recommended)".